Someone who has used the explanatory-output-style plugin and also wants interactive learning features can get both from a single plugin. Anthropic's learning-output-style plugin includes everything that explanatory-output-style does and adds requests for the user's own code contributions. This inclusion of the explanatory functionality is what separates the plugin from the original Learning output style, which was unshipped.